**Worked example: watching a subagent write (Python SDK)**

A developer runs a multiagent session in Claude Managed Agents (beta), where each session thread has its own event stream. She enabled event deltas, the live `event_start` and `event_delta` text previews, on the session-level stream, yet the subagent's text never shows up as it is generated.

A stream lacking preview events has two possible causes: that connection did not opt in, or the turn never reached the thread it streams. Her connection did opt in, so the thread is the suspect. The session-level stream previews only the primary thread. She lists the threads, which corresponds to `GET /v1/sessions/{session_id}/threads`, to learn which one ran, and picks a child by its non-null `parent_thread_id`:

```python
child_thread = next(
    thread
    for thread in client.beta.sessions.threads.list(session.id)
    if thread.parent_thread_id is not None
)

with client.beta.sessions.threads.events.stream(
    child_thread.id,
    session_id=session.id,
    event_deltas=["agent.message"],
) as stream:
    for event in stream:
        match event.type:
            case "event_delta":
                print(event.delta.content.text, end="")
            case "agent.message":
                print()
                for block in event.content:
                    if block.type == "text":
                        print(block.text, end="")
            case "session.thread_status_idle":
                break
```

She repeats `event_deltas` here because the opt-in is tied to a connection and the session does not remember it.

Two surprises may remain. Text that the subagent already streamed will not be previewed after the fact, since deltas reach only an open, opted-in connection, are never replayed, and cannot be requested again, on thread streams just as on the session stream. And if she tests the raw URL and sees a 404, the path or an ID is wrong, or the managed-agents beta header is missing altogether. Thread endpoints are beta-gated and do not exist without that header.